**A pushed plugin change hasn't appeared on devices**

An administrator pushes a fix to a plugin's repository, yet devices running Claude Desktop on 3P still have the earlier code. This is expected when the plugin lives in a repository separate from the marketplace that lists it. A change to the marketplace delivers the fix, and so does a user refreshing the marketplace or updating the plugin. This is the update rule for plugins listed from another repository.